For a meeting invitation extracted by Claude, you can constrain what kind of string a field holds but not how many characters it has. Claude structured outputs (JSON outputs and strict tool use) support `email` for the organizer and `duration` for how long the meeting runs:

```json
{
  "type": "object",
  "properties": {
    "organizer": {"type": "string", "format": "email"},
    "length": {"type": "string", "format": "duration"}
  },
  "additionalProperties": false
}
```

The other available formats are `date-time`, `date`, `time`, `hostname`, `uri`, `ipv4`, `ipv6` and `uuid`. A cap or floor on the subject line would need `maxLength` or `minLength`, and those string constraints are unsupported.